**Counting conversations and sessions that used a connector**

Claude.ai measures connector use in conversations, while Claude Code and Cowork measure it in sessions, and the Claude API reports each separately. A Claude Enterprise organization calling `GET /v1/organizations/analytics/connectors` with a `read:analytics` key should expect approximate values (typically under 2% error) when it queries a date range, and null on an aggregated row whose distinct count cannot be computed. The Claude.ai figure is `distinct_conversation_connector_used_count` inside `chat_metrics`. The session figures are both named `distinct_session_connector_used_count`, one inside `claude_code_metrics` and one inside `cowork_metrics`.